RNA quality control in the totalVI CITE-seq reference of the scvi-tools skill (Anthropic's Bio-Research plugin) begins by flagging mitochondrial genes: `MT-` for human, `mt-` or `Mt-` for mouse. After computing metrics with scanpy (`sc`), it keeps cells with `n_genes_by_counts` above 200 and `pct_counts_mt` below 20, then filters genes with `min_cells=3`.

```python
adata.var['mt'] = (
    adata.var_names.str.startswith('MT-') |
    adata.var_names.str.startswith('mt-') |
    adata.var_names.str.startswith('Mt-')
)
sc.pp.calculate_qc_metrics(adata, qc_vars=['mt'], inplace=True)

adata = adata[adata.obs['n_genes_by_counts'] > 200].copy()
adata = adata[adata.obs['pct_counts_mt'] < 20].copy()

sc.pp.filter_genes(adata, min_cells=3)
```